For months a crossword-publishing app has kept its own running tally of what each puzzle-building agent consumes, multiplying usage by prices in a spreadsheet and killing the job past a threshold. The maintainer would like to retire that code but first needs to know what a built-in cap would measure.

A session budget in Claude Managed Agents (beta) measures list cost. The platform prices everything that the session consumes at public list rates and keeps a running total. It compares that total with `max_list_cost` (`maxListCost` in Java and PHP, `MaxListCost` in C# and Go), and the session stops issuing new model requests once the total reaches it.

The maintainer sets `max_list_cost` inside the `budget` object when creating the session, with `amount` as a string of US cents, so `"500"` means $5. The request that crosses the cap still completes, so the final figure can land a fraction above it.